**Auto mode improvements in Claude Code 2.1.281**

Auto mode was improved in two ways in Claude Code 2.1.281. The first concerns its permission classifier: after a session is resumed in a new process, the classifier can now reuse its earlier prompt cache instead of rewriting it. The second concerns the denial message, which was improved so that Claude treats a denial as covering the outcome, not only the exact command.